An operations lead who owns her company's Claude Team organization gets a worried message from a front-end developer. He relies on Claude for quick React prototypes and flow diagrams, and he asks her to switch off the feature that makes spreadsheets and slides, fearing that it replaces his workflow.

She can leave it on. The prototypes and diagrams are artifacts, and artifacts keep working while code execution and file creation is enabled. Users can still create HTML or React apps, markdown documents, mermaid diagrams and SVGs, for example. The developer can ask for a React app or a mermaid diagram, while colleagues in finance go on generating Excel and PowerPoint files. On Team plans the capability is on by default, and owners control it under Organization settings > Capabilities. One change is worth mentioning to him: Claude builds artifacts in its computing environment, so the experience may look slightly different.